**Design note: how the Excel demo agent's folder is laid out**

In the anthropics/claude-agent-sdk-demos repository, the folder `excel-demo/agent` holds an Excel-specialized agent that handles spreadsheets by using the xlsx skill. Its contents can be sorted by the role that each item plays.

| Role | Item | What it holds |
|---|---|---|
| Instructions | `CLAUDE.MD` | Instructions for the Excel Agent |
| Skill | `.claude/skills/xlsx/` | The xlsx skill files |
| Dependencies | `requirements.txt` | The Python dependencies |
| Template | `budget_tracker_template.py` | A Python template for budget tracking |
| Sample data | `Budget_Tracker.csv` | Sample budget data |
| Sample data | `Income_Tracker.csv` | Sample income data |

The agent's instructions and its skill are stored in separate places. `CLAUDE.MD` is a single file in the agent folder, while the xlsx skill that the agent has access to occupies its own directory under `.claude/skills/`. A developer who wants to read the agent's instructions opens the first, and a developer who wants to inspect the spreadsheet skill opens the second.

The three remaining working files share a finance theme. Someone who needs a starting point in Python for tracking a budget can begin with `budget_tracker_template.py`. The two CSV files supply data to try things on: budget figures are in `Budget_Tracker.csv`, and income figures are in `Income_Tracker.csv`.

For the Python packages that the agent depends on, the file to consult is `requirements.txt`.